### `Cloud sessions aren't available with <provider>.`

`Cloud sessions aren't available with <provider>.` is an error from `claude --cloud <session-id>` that appears when Claude Code is configured for a third-party provider. In place of `<provider>`, the message uses the label from your configuration, for example `Amazon Bedrock` or `Google Vertex AI`. To clear it, remove that provider's configuration, such as by unsetting the `CLAUDE_CODE_USE_BEDROCK` variable, and then sign in with an Anthropic account:

```bash
claude auth login
```